Twenty-four tools, spread across subscribers, campaigns and groups, make up the tool list of one email marketing plugin for Claude. Imports are covered alongside the subscriber tools. The list opens with `add_subscriber`, passes through campaign entries like `schedule_campaign`, and ends with `unassign_subscriber_from_group`. This is the set named in the Claude marketplace listing for MailerLite.